**Clear more at once when async results fill the prompt**

Removing old tool results one at a time is hard on prompt caching, since the cache is invalidated on every removal. This can occur on the Claude Messages API when async tool results keep a prompt over the default `input_tokens` trigger of `clear_tool_uses_20250919`: an ordinary result arrives, an older one is cleared, and the cycle can repeat with the next arrival. To have the clearing done in bigger batches, set `clear_at_least`.